`apikey`, `env` and user context make up the runtime config that a host app provides when it embeds the SDK snippet in a Zoom Virtual Agent integration. Embedding is the second step of the lifecycle given by the virtual-agent skill in the Zoom plugin for Claude. The first step, done beforehand, is to provision the bot flow and the campaign/entry configuration.